An empty page of channels from the beta Claude Tag API (Claude Enterprise organizations only) can be followed by more results, and so can a page shorter than the limit. A paging loop therefore shouldn't count items to decide when to stop. It should check the cursor, pass it untouched as `page` (C#, Go: `Page`) without parsing, editing or constructing it, and exit when the response contains `"next_page": null`.